`design_project_artifact_published` is an activity type (`DesignProjectArtifactPublished`) returned by the Claude Compliance API at `GET /v1/compliance/activities`. It records that content from a Claude Design project was published as a claude.ai artifact. The result is a snapshot of one of the project's files that can be viewed outside the project's sharing settings. The activity identifies the project in `design_project_id`, with a value such as "design_proj_01HX...", and may include `project_type`, which is "project", "template", or "design_system".